Creating a second agent is the remedy when Claude Platform on AWS rejects a Managed Agents scheduled deployment (beta) with status 400 because the agent has no IAM role. Editing the existing agent will not help, since a role is accepted only while an agent is being created, and never through the Claude Console. Give the new agent `{"type": "aws_role", "role_arn": "arn:aws:iam::123456789012:role/example-role"}`, with your own role's ARN, as the value of its `execution_identity` field.